A property-management platform uses Claude Managed Agents (beta) to triage maintenance requests. Its developer needs a weekly job that pulls usage into the company's own reporting system, split by agent and also by individual run. So far she has been fetching sessions one at a time and adding the numbers up herself.

The Usage and Cost Analytics API provides this breakdown programmatically. Grouping by `agent_id` gives session usage for each agent, and grouping by `session_id` gives usage for each session. Her job can use the first grouping to compare the triage agent with the platform's other agents, and the second to find the runs that consumed the most.

For a manual look at token usage by agent, the Claude Console's **Usage** page offers **Group by** set to **Agent**.